**Q: Beyond the two revenue breakdowns, what else gets charted in Financials in Anthropic's initiating-coverage template?**

The report template of the initiating-coverage skill, in Anthropic's anthropics/financial-services repository, lists six more charts for pages 21-24. They sit alongside the two must-haves, revenue by product or segment and revenue by geography.

- Revenue growth trajectory is a line chart with annotations.
- Gross margin evolution is a line chart.
- Operating margin progression can be a waterfall or a line.
- Free cash flow trajectory is a combination of bars and a line.
- Key operating metrics appear in a multi-panel dashboard.
- The scenario comparison is a grouped bar chart of the Bear, Base and Bull cases.

Operating margin is the one chart of these six where the template offers a choice of format.